**Issues in anthropics/claude-ai-mcp**

The Issues section of anthropics/claude-ai-mcp accepts two kinds of submission. One is a bug report about MCP servers or integrations, and the other is a request for a new feature or an improvement. MCP is the Model Context Protocol, and this GitHub repository is the communication hub for its integration in Claude.ai.